**Q: If three people all try to stop the same Claude Design migration, I assume the Compliance API gives me three events. How do I match them to the right run?**

You will see one event at most. The Compliance API activity feed (`GET /v1/compliance/activities`) records `design_systems_migration_stop_requested` only for a stop request that was accepted, and never more than once for each migration of Claude Design projects to claude.ai artifacts.

For matching, read `design_systems_migration_id`, a string such as "dsmg_01HX...". It names the migration the same way as the `design_systems_migration_started` activity that was recorded when a member started the run, so joining the two activities on that field pairs each stop request with its start.